What you receive from Claude Sonnet 5.6 under strict tool use or structured outputs can be shorter than what the response used in output tokens. Sizing the limit from returned length alone therefore leaves too little room. Estimate the output with thinking included, then allow roughly twice that amount: an estimate of 4,000 tokens suggests a limit near 8,000. Set the figure in `max_tokens`, which Go and C# call `MaxTokens` and PHP and Java call `maxTokens`.